Registration numbers, class designations and first-use dates are the most common sites of error in a trademark triage memo, according to the notice that closes it. Before reliance, each case, statute, registration number and database result has to be checked against its authoritative source, and a result that cannot be opened should not be cited. This Citation verification notice is the last part of the memo template in `/ip-legal:clearance`, a skill of Anthropic's ip-legal plugin in the claude-for-legal GitHub repository.